Keeping Claude's file writes inside the current working directory takes three steps in Python: resolve the directory once, resolve each requested path against it, and compare the two. When the comparison fails, the tool is skipped and the call is answered with a `tool_result` marked `"is_error": True`. When it passes, the application's `run_tool` function receives the resolved string in place of the original. The comparison is `is_relative_to(ROOT)`.

```python
ROOT = Path.cwd().resolve()

for block in tool_uses:  # tool_use blocks from a Claude API response
    args = block.input   # validate types before this point is trusted
    target = (ROOT / args["path"]).resolve()
    if not target.is_relative_to(ROOT):
        tool_results.append({"type": "tool_result", "tool_use_id": block.id, "is_error": True,
                             "content": "path escapes the project root"})
        continue
    tool_results.append({"type": "tool_result", "tool_use_id": block.id,
                         "content": run_tool(block.name, {**args, "path": str(target)})})
```